**Q: What values can `recurrence` take in a claude-for-manufacturing NCR?**

Four. In the nonconformance report (NCR) contract of the claude-for-manufacturing plugin, the record that `ncr-writeup` hands to `root-cause-capa`, `recurrence` is a required enum:

```
first_occurrence
recurrence_prior_capa_held
recurrence_prior_capa_failed
no_searchable_history
```

Two of the values describe a repeat and differ in whether the earlier CAPA (corrective and preventive action) held or failed. The other two, `first_occurrence` and `no_searchable_history`, are kept apart on purpose, because a lack of usable history is not evidence that the problem is new.